Tidying up a busy Slack channel, a lab coordinator named Oskar deleted his opening message in a thread where Claude was compiling an equipment inventory. He expected the work to carry on in the replies. Claude went quiet.

Which message gets deleted matters to Claude Tag, which is Claude working in Slack. Removing the first message of a thread makes Claude stop working in that thread, and the session closes. Removing a later reply behaves differently: that deletion doesn't reach Claude at all, and Claude still acts on the text it already read.

Anyone who wants Claude to continue in a thread should leave the opening message in place. To change direction, a new reply such as "ignore that, do X instead" does the job. Oskar can start a fresh thread for a clean session.